`IdentityTokenFile` is the Anthropic Python SDK class that points Workload Identity Federation at a file holding the identity provider's token. It becomes the `identity_token_provider` of `WorkloadIdentityCredentials`, which also takes the rule, organization, service account, and workspace IDs and is given to the client as `credentials`. All three names import from `anthropic`, and calls to the Claude API proceed as usual afterward.

```python
from anthropic import Anthropic, WorkloadIdentityCredentials, IdentityTokenFile

client = Anthropic(
    credentials=WorkloadIdentityCredentials(
        identity_token_provider=IdentityTokenFile(
            "/var/run/secrets/anthropic.com/token"
        ),
        federation_rule_id="fdrl_...",
        organization_id="00000000-0000-0000-0000-000000000000",
        service_account_id="svac_...",
        workspace_id="wrkspc_...",
    ),
)

message = client.messages.create(
    model="claude-opus-5-6",
    max_tokens=1024,
    messages=[{"role": "user", "content": "Hello, Claude"}],
)
```